Matching content does not excuse a stale number in Claude Managed Agents. Take an agent now at version 3 whose `name` is "Changelog writer". This body, sent to `POST /v1/agents/{id}`, would leave the name as it is:

```json
{"version": 2, "name": "Changelog writer"}
```

It fails with a 409 anyway, because 2 is not the current version. The check at work is the optimistic concurrency enabled by supplying `version`, and it applies even when the sent fields equal the stored values. The caller re-reads the agent and tries again.